**Undoing a test key after a proof of concept**

*Q: During a trial I attached a throwaway Azure Key Vault key to one of our Claude Platform workspaces. The trial went well and we want the real key on it now. Where's the detach button?*

There isn't one. Once a customer-managed key (CMEK, an encryption key you hold in your own key management service) is attached to a workspace, the attachment is permanent: you can neither remove it nor exchange it for another key. The one change that works in place is rotating the key material inside that same key. Your production key is a different key, so on Claude Platform it needs a newly created workspace. Attach the production key to that workspace and move your traffic over to it.